**Q: Any way to stop Claude from retrying outside the sandbox without hand-editing JSON?**

Yes. In a Claude Code session, run `/sandbox`, open the **Overrides** tab, and select **Strict sandbox mode**. That turns off unsandboxed retries, the ones in which Claude reruns a command with the `dangerouslyDisableSandbox` parameter, for example after the sandbox has blocked it.

The settings key that governs these retries is `sandbox.allowUnsandboxedCommands`. It defaults to `true`, which permits them, and `false` is the strict value. Strict mode does not pull in commands that match a `sandbox.excludedCommands` entry: those can still run outside the sandbox.